Before a quarterly meeting, the treasurer of a small charity has to report on holdings that mix shares, bonds and a gold position. She needs both current prices and past ones, and she would rather not collect them from separate providers.

With the Twelve Data connector for Claude, she can get real-time and historical OHLCV prices, where OHLCV stands for open, high, low, close and volume. The coverage spans six kinds of instrument: stocks, forex pairs, cryptocurrencies, ETFs, commodities and bonds, across 50+ global exchanges. She names the instrument and the period in plain English, and the connector selects the endpoint and builds the parameters. Her plan matters here: a free API key is available at twelvedata.com, while real-time data and global exchange coverage are among the things that paid plans unlock.